**Q: During a workflow run in Claude Managed Agents, can I see what the individual agents are doing? And can my agent ask one of them a follow-up question afterward?**

Yes to the first, no to the second. A workflow run is the server's background execution of a program that the agent wrote to run many agents, under multiagent orchestration (beta). You track the run by its phases, and every one of its threads is readable.

The agent, however, can't send follow-up messages to those threads, and the server archives each of them by the end of the run. When follow-up matters, delegate to subagents instead: a subagent's thread stays available until you archive it, so the agent can message it again.